**How MCP completion appears to users**

Completion, the Model Context Protocol (MCP) feature through which servers suggest argument values for prompts and resource templates, is designed for interactive experiences similar to code completion in an IDE. An application may, for example, show suggestions in a dropdown or popup menu as the user types and let the user filter and select among them. That is only one possibility. The protocol does not mandate a specific user interaction model, and an implementation can use whatever interface pattern suits it.